Estimating how much text fits in a 1M token context window depends on which tokenizer does the counting. With the tokenizer first used by Claude Opus 4.7, identical text runs to about 30% more tokens than it did on earlier models, and content and workload shape move the exact number. The two models released on June 9, 2026 used that tokenizer, offered the 1M token window as their default, and allowed 128k output tokens at most: Claude Fable 5 and Claude Mythos 5.